Personal preferences and per-project overrides that you saved on your computer don't follow you into a Claude Code cloud session. The cloud environment is a different machine with a newly made clone of the repository, so it never reads your copies of two files. One is the user settings file, `~/.claude/settings.json`, in your home directory. The other is the project local file, `.claude/settings.local.json`, which the clone doesn't contain.